**Timeline: The Life of a Matter in ai-governance-legal**

This sequence follows one engagement, with the slug (short identifier) `vendor-xyz-nda`, through the matter-workspace skill of the ai-governance-legal plugin in Anthropic's claude-for-legal repository. At each stage the skill tells Claude to show what changed and confirm with the user before writing.

**Opening.** The lawyer runs `/ai-governance-legal:matter-workspace new vendor-xyz-nda` and completes an intake interview. The skill then writes `matter.md`, seeds `history.md` with one "Opened" entry and creates `notes.md` as an empty file. The matter is not yet active, because Claude is told to ask about switching and not to switch on its own.

**Activation.** Running `/ai-governance-legal:matter-workspace switch vendor-xyz-nda` changes the `Active matter:` line in the practice-level `CLAUDE.md`, the plugin's practice profile.

**Working period.** While the engagement runs, `matter.md` carries the client, counterparty, matter type, key facts and overrides. The dated log in `history.md` covers events, decisions, drafts and reviews, `notes.md` takes free-form working notes, and an optional `outputs/` subfolder holds skill outputs. Other matters stay out of reach, since the skill forbids reading across matters unless `Cross-matter context` is `on` in the practice-level `CLAUDE.md`.

**Closing.** The command `/ai-governance-legal:matter-workspace close vendor-xyz-nda` logs the close date in `history.md` and moves `matters/vendor-xyz-nda/` to `matters/_archived/vendor-xyz-nda/`. If this was the active matter, the `Active matter:` line becomes `none — practice-level context only`.

**After closing.** Archiving is not deletion. The folder remains readable for retention and conflicts purposes.